**`mcpServers` migration to Claude Managed Agents: one setting or two?**

Two. The Claude Agent SDK lets you configure and authenticate MCP servers in a single spot, the `mcpServers` option in TypeScript or `mcp_servers` in Python. Claude Managed Agents (beta) separates those concerns across two objects. The servers are declared on the agent, the persisted definition that you create once with `client.beta.agents.create(...)` and reuse. Their credentials come from a vault supplied on the session, the object you start with `client.beta.sessions.create(...)`.

When porting, go through your existing MCP block and divide it: server declarations belong to the agent, and credentials are provided through the session's vault.